**Three ways a Terraform apply can go wrong**

The remedy for a failed Terraform apply in Enterprise Frontier Safeguards (EFS, in beta) customer-owned storage setup depends on the cause.

- **The first apply stopped partway.** Repeat it, and the missing resources are created.
- **A different AWS account holds the bucket name.** Nothing was created, and retries are no use. Delete the storage destination, connect a new one under another name, and use the commands that the Claude Console dialog supplies for the new destination.
- **An earlier apply left the bucket in your own account.** The name stays. Restore the folder's state or run `terraform import`.